**Prompt's ready. What's the actual Python call that gets the summary out of Claude Haiku?**

Use `client.messages.create` from the Anthropic Python library. The Claude Cookbook recipe for summarizing web pages passes three arguments: `model`, `max_tokens=2048` and `messages`.

```python
from anthropic import Anthropic

client = Anthropic()
MODEL_NAME = "claude-haiku-5-5"
messages = [{"role": "user", "content": prompt}]

response = client.messages.create(model=MODEL_NAME, max_tokens=2048, messages=messages)
summary = "".join(block.text for block in response.content if block.type == "text")
print(summary)
```

In this code, `prompt` is a string holding the fetched page content and the request for a summary. The second-to-last line gathers the text blocks by their type, since the Claude API response may start with a thinking block.